# Find the bug: three short snippets for the Anthropic TypeScript SDK

Each snippet uses `@anthropic-ai/sdk` and contains a mistake. The variables `client` and `anthropic` are `Anthropic` instances.

**Snippet 1: reading a Message Batch**

```typescript
const results = await client.messages.batches.results(batch.id);
for (const entry of results) {
  console.log(entry.result.message.content);
}
```

Batch results are consumed by async iteration, so the loop needs `for await`. It also skips the test on each entry's result type. A further condition applies before any of this runs: results are accessible once the batch's `processing_status` equals `'ended'`, which marks it as processed. The corrected loop:

```typescript
for await (const entry of results) {
  if (entry.result.type === "succeeded") {
    console.log(entry.result.message.content);
  }
}
```

**Snippet 2: passing Model Context Protocol (MCP) tools to the beta tool runner**

```typescript
const { tools } = await mcpClient.listTools();
await anthropic.beta.messages.toolRunner({
  model: "claude-opus-5-6",
  max_tokens: 1024,
  messages: [{ role: "user", content: "Use the available tools" }],
  tools: mcpTools(tools)
});
```

The converter `mcpTools()`, from `@anthropic-ai/sdk/helpers/beta/mcp`, is missing its second argument. It expects the tool list and then the connected MCP client: `tools: mcpTools(tools, mcpClient)`.

**Snippet 3: reporting a failure from a tool's `run` function**

```typescript
throw new ToolError({ reason: result.error });
```

Throwing `ToolError` is the right way to tell the model that a tool failed, but the argument has to be a string or text blocks, and an arbitrary object is neither. The fix, with its import:

```typescript
import { ToolError } from "@anthropic-ai/sdk/resources/beta/messages";

throw new ToolError(`Failed to load page: ${result.error}`);
```

A plain `Error` thrown from `run` also reaches the model, because its message is converted to a text content block.